**Questions and answers: getting a PDF to Claude for cited responses (Python SDK)**

*The report I need is already online. Must I download it first?*

No. The Claude API citations feature, which ties Claude's statements to passages in your documents, can take a PDF by address. Give the `document` block a `url` source, turn citations on, and put your question in a `text` block after it:

```python
import anthropic

client = anthropic.Anthropic()

response = client.messages.create(
    model="claude-opus-5-6",
    max_tokens=1024,
    messages=[{
        "role": "user",
        "content": [
            {
                "type": "document",
                "source": {
                    "type": "url",
                    "url": "https://assets.anthropic.com/m/1cd9d098ac3e6467/original/Claude-3-Model-Card-October-Addendum.pdf",
                },
                "citations": {"enabled": True},
            },
            {"type": "text", "text": "Summarize this document."},
        ],
    }],
)
```

*And if the PDF exists only on my disk?*

Read the bytes, encode them as base64, and replace the `source`. This form states the media type, `application/pdf`:

```python
import base64
import pathlib

pdf_base64 = base64.standard_b64encode(
    pathlib.Path("/path/to/document.pdf").read_bytes()
).decode()

source = {"type": "base64", "media_type": "application/pdf", "data": pdf_base64}
```

Keep `"citations": {"enabled": True}` on the block and pass it to `client.messages.create` as before.

*Are those the only two routes?*

There is a third. A PDF uploaded through the Files API can be referenced by its `file_id`, so the full list is base64 data, URL, and `file_id`.

*My PDF is a scanned invoice. Would a different route make it citable?*

It wouldn't, because the limit lies in the file's content. Citations come from text, and Claude can't cite images. A PDF that is a scan with no extractable text can't be cited, however it is delivered.